A travel agent has just published a digital brochure of winter tours and wants to send it to a couple who asked about skiing trips. She would like the message to carry the agency's branding.

The Flipsnack connector for Claude can share a collection by email, and it uses the brand settings of the Flipsnack workspace when it does so. The branding therefore comes from what the agency has set up in its workspace. The feature applies to a published collection, so her timing is right: the winter brochure is already published.

She asks Claude to email the brochure to the couple. The connector's tools include `collection_send_email`, and the call is limited to the Flipsnack account she signed in with. Using the connector requires admin access to a workspace on a paid plan.